**Worked example: revising an explainer made with Claude Motion**

Suppose an analyst at a company on a Claude Enterprise plan wants a short animated explainer about quarterly results. She has a headline, a bar chart, a few shapes, and a product image, and she plans to use Claude Motion, Anthropic's feature for animated explainers.

**Step 1: Check the plan.** According to Anthropic's announcement of October 8, 2026, Claude Motion was in beta on Team and Enterprise plans, so her plan qualified. (Claude Dashboards, announced with it, was in beta on paid plans.)

**Step 2: Get it enabled.** On Enterprise, Claude Motion starts out off, as does Claude Dashboards. She asks an admin, who turns it on in Organization settings > Artifacts.

**Step 3: Ask for the animation.** Her materials fall within what Claude Motion animates: text, charts, shapes, and images. Claude Motion writes code to set them in motion. No video generation model is called to produce the result.

**Step 4: Make corrections.** Reviewing the explainer, she finds three problems. One word in the headline is wrong, one figure on the chart needs updating, and the image appears too early. These are a word, a number, and a timing, and all three kinds of detail remain editable in a Claude Motion animation. The reason is the method used in step 3: the animation is code, so any word, number, or timing in it can still be changed.